Repairing flawed eval items one by one, or screening them out with a filter after the fact, tends to miss related items that carry the same bug. In task sets built by a pipeline (templated, synthetic or model-written), a visible defect usually points to a cause upstream, so the suggested remedy is to change the generator and regenerate the tasks. The Phase 1 audit checklist in Anthropic's eval-audit-and-sweep skill, `references/audit.md` in the cwc-workshops repository, sums this up as "fix the generator, not the filter."